Either a parsed event comes back or an exception is raised: those are the outcomes of verifying a Claude Managed Agents (beta) webhook in Java. Verification covers the timestamp as well as the signature, and the exception type is `AnthropicWebhookException`. The secret needs no argument in code if the client came from `AnthropicOkHttpClient.fromEnv()`, because such a client picks it up from the environment variable `ANTHROPIC_WEBHOOK_SIGNING_KEY`. In the Anthropic Java SDK, the method that does all of this is `client.beta().webhooks().unwrap(...)`, which takes an `UnwrapWebhookParams` holding the unmodified request body and the headers.